**Q: I submitted a skill to my company's Claude library for review, then spotted a mistake and fixed it in my copy. Will the reviewer see the corrected one?**

They won't. In a Claude Team or Enterprise organization, reviewers look at a fixed version: exactly the skill or plugin you submitted. You can keep editing your own copy while the request is open, but those edits don't reach the organization until you submit a new version and that version is approved.

To get the correction out, submit the fixed skill as a new version. For reviewers, this means the files they read in the request are the ones they approve, whatever the author changes in the meantime.